A finance analyst at a logistics company inherits a script that fills a spreadsheet with what the company spent on Claude each day. Nobody remembers what it calls, and she wants to know whether the numbers can be trusted before month end.

The script calls the Claude API's Get Cost Report endpoint, `GET /v1/organizations/cost_report`. It returns a report of the organization's Claude API costs in USD, aggregated into daily buckets, where each bucket covers one day. That matches a spreadsheet with one row per day.

```bash
curl -G https://api.anthropic.com/v1/organizations/cost_report \
    -H 'anthropic-version: 2026-10-21' \
    -H "Authorization: Bearer $ANTHROPIC_API_KEY" \
    -d 'starting_at=2025-08-01T00:00:00Z'
```

She should also note that this is a legacy endpoint, part of the legacy Usage and Cost API. Anything newly built should use `GET /v1/organizations/analytics/cost` in the Usage and Cost Analytics API.